# Questions and answers about Claude Code dynamic workflows

A dynamic workflow is a JavaScript script, written by Claude, that orchestrates many subagents in the background. It is available on all paid plans, with Anthropic API access, and on Amazon Bedrock, Google Cloud's Agent Platform, and Microsoft Foundry; on Pro it is turned on from the Dynamic workflows row in `/config`.

**Won't parallel agents overwrite each other during a migration?**
Ask for isolated copies. The workflow discovers the files, transforms each one in its own copy so edits don't conflict, and verifies each result. For example: "use a workflow to migrate every component under src/components/ from JavaScript to TypeScript, working on each file in its own isolated copy".

**Can it keep going until my type check is clean?**
Yes. It can run a checker, fix the failures, and repeat until the check passes or progress stops: "use a workflow to run tsc --noEmit and keep fixing the reported errors until the type check passes or two rounds in a row make no progress".

**Is there a ready-made research workflow?**
`/deep-research` is bundled. It follows the research shape of sending readers across changelogs, issues, and docs and then synthesizing. A narrower prompt also works: "use a workflow to research how our three competitors handle rate limiting: read their public docs and recent changelog entries in parallel, then compare the approaches".

**In auto mode, does the script's `agent()` prompt count as my request?**
No. Claude Code marks it as script-computed text, so the classifier reviewing that subagent's actions doesn't treat it as coming from you.

**How do I change a workflow I saved?**
Run `/workflow-authoring` first (Claude Code v2.1.248 or later) to load Claude's script-writing reference. Edit the `.js` file or ask Claude, then run `/reload-skills` and `/<name>` to use the new version in the current session.